The campaign-plan skill in Anthropic's Marketing plugin builds its content calendar week by week, or day by day for short campaigns. The calendar is formatted as a table with this header:

```
| Week | Content Piece | Channel | Owner/Notes | Status |
|---|---|---|---|---|
```

It shows what content to produce, which channel each piece targets, key milestones and deadlines, and dependencies between pieces. The skill's example of a dependency is "landing page must be live before paid ads launch".